Running built-in tools, obtaining MCP tools and launching sessions on a timetable are three separate jobs, and the Claude Managed Agents beta on Amazon Bedrock pairs each with an AWS service. Scheduled session starts can come from Amazon EventBridge Scheduler. MCP tools reach an agent through Amazon Bedrock AgentCore Gateway. Built-in tools that run inside the developer's AWS account, in one container per session, are handled by Amazon Bedrock AgentCore Runtime.